Before choosing a model for a tenant-support bot, a property manager's developer builds a spreadsheet comparing candidates. The bot reuses a long building handbook in each request, so most of its input would be read back from the prompt cache. He fills that column by taking one tenth of every model's input price.

That shortcut misprices many models, because the cache read rate varies by model:

- 2.5% of base input on Claude Fable 5.2, Mythos 5.2, Fable 5.1 and Mythos 5.1
- 5% on Claude Opus 5.6, Opus 5.5, Sonnet 5.6 and Sonnet 5.5
- 10% as the default rate otherwise

The correction changes his comparison. Claude Fable 5.2 has an $8 / MTok input price, and 2.5% of it is $0.20. Claude Opus 5.5 has a $4 input price, and 5% of it is also $0.20 / MTok.